**Q: I teach an evening programming class, and I'd like each student to open a Claude API account and load a dollar or two of credit. Will that work?**

A dollar or two is below the floor. The Claude Console sets the minimum credit purchase for the Claude API at $5 USD, so a student who buys credits needs to spend at least that much. Purchases happen on the Console's Billing page, `platform.claude.com/spending/billing`. Keep in mind that new accounts arrive without free credits and that the API has no free tier. A student who has a Claude Max, Ultra, or Team plan can skip the purchase and claim the monthly API credits that come with that plan.